**Matching Claude Academy enrollments to your member list**

To connect a Claude Academy enrollment from the Admin API to a person in your organization, use the user ID that also appears in the List members response. On the enrollment, that value is `actor.user_id`. A verified email address is available as `actor.email_address`, although it is `null` for a member without one. Check the actor's type before reading either field, since more types can be added by Anthropic and both fields appear only when `actor.type` equals `user_actor`.